# The context window and compacting in Claude Desktop on Claude for Government

Claude can keep only a certain amount of a conversation in view at one time. That amount is the context window, and it is counted in tokens. A token is a short piece of text, roughly a word or part of a word.

In Claude Desktop on Claude for Government, window size depends on the model. Some models offer a window of about one million tokens, abbreviated 1M. When a person starts a new conversation or a new task on one of these models, that new work uses the 1M window. On Claude Desktop versions before 2.31226.0, such a model has two picker entries, so the person should confirm that the one marked **1M context window** (**1M** in Code) is selected.

Long work is handled through a step that the app calls compacting. When a conversation or task gets long, Claude writes a summary of the earlier part to make room, and then continues from that summary. Window size affects the timing: compacting comes later with a 1M window than with a window of about 200,000 tokens (200K).

Conversation length has a cost before that point arrives. Until Claude compacts, every message that the person sends carries the whole conversation with it. Two effects follow in Claude for Government. A longer conversation uses more of the person's allowance, and responses can take longer to start.

These facts describe a trade-off. A 1M window postpones the moment when a summary replaces the earlier part of the conversation, and throughout that longer stretch each new message sends everything that came before it.